**Glossary: five terms met when setting up Claude Managed Agents**

Claude Managed Agents is in beta and uses the beta header `managed-agents-2026-04-01`. The terms below come up early in an integration.

**MCP connector.** The means by which MCP servers are declared on an agent. Managed Agents supports two kinds of server: remote ones that expose an HTTP endpoint, and private ones.

**MCP tunnel.** The path by which Managed Agents reaches a private MCP server. A remote server with an HTTP endpoint is the other supported case.

**Streamable HTTP.** The MCP transport that a server should support when an agent is going to use it. It is the recommended choice over SSE, which is deprecated. An SSE-only server is not shut out, though: an automatic fallback keeps it working.

**Prebuilt worker.** A ready-made component that drives an environment of type `self_hosted`. These workers come with `ant beta:worker` CLI flags, environment variables, filesystem paths and SDK helper options.

**Span event.** An observability marker that wraps a piece of activity so that its timing and usage can be tracked. There are five in total. Two wrap a model inference call:

- `span.model_request_start`
- `span.model_request_end`

Three wrap the evaluation of an outcome, which is a goal defined for the agent to work toward:

- `span.outcome_evaluation_start`
- `span.outcome_evaluation_ongoing`
- `span.outcome_evaluation_end`